**`CLAUDE_DESKTOP_ADD_REPO`**

`CLAUDE_DESKTOP_ADD_REPO` controls whether the Claude Desktop `.deb` for Linux (beta) registers Anthropic's apt repository. To turn registration off, create the file `/etc/default/claude-desktop` before installing the package, containing this line:

```bash
CLAUDE_DESKTOP_ADD_REPO="false"
```

Without the repository, apt doesn't deliver new versions of the app. Updating then means re-running the `curl` command that downloads the `.deb` and reinstalling, or registering the repository later.